**Q: Turned on guardrail tracing in our Claude apps gateway. One client now gets a 400. Why?**

Check whether that client puts an `amazon-bedrock-*` field in its `/v1/messages` request body. On an upstream that sets `guardrail_trace`, the gateway answers 400 to any such request. Removing the field from the request body avoids that rejection.

`guardrail_trace` is the Amazon Bedrock upstream setting in `gateway.yaml` that logs which guardrail filter fired, as `guardrail.trace` events in the audit log, and it requires Claude Code v2.1.314 or later on the gateway server. A matching rule applies to a Bedrock upstream that has a `guardrail` block: a `/v1/messages` request with a field such as `amazon-bedrock-guardrailConfig` gets a 400 there too.